**Q: Writing one integration test for effort-only system messages that has to pass on every platform. The newer Opus seems safest, so Opus 5.6?**

Pick Claude Opus 5.5. It is the only model on every supported list for per-message effort: the Claude API, both Google Cloud offerings, both Microsoft Foundry hostings, both Amazon Bedrock offerings and Claude Platform on AWS. Claude Opus 5.6 is missing from Microsoft Foundry (hosted on Azure) and from the three-model Amazon Bedrock list.

Per-message effort is a Messages API beta that changes the level for later turns with a message like this:

```json
{"role": "system", "content": [], "output_config": {"effort": "low"}}
```

Your test still needs one platform-specific branch. The value `mid-conversation-output-config-2026-07-01` is normally sent as a beta header, while Amazon Bedrock (`bedrock-runtime`) expects it in the request body's `anthropic_beta` array.